Sizing the token limit to the length of the expected label is a mistake with Claude Haiku 5.5. The word "neutral" is short, but thinking is on by default for `claude-haiku-5-5`, and that thinking draws on the same allowance as the reply. The allowance is the `max_tokens` parameter, which Anthropic's Python batch classification example for the Claude Message Batches API gives a value of 1024.

```python
Request(
    custom_id="classify-0",
    params=MessageCreateParamsNonStreaming(
        model="claude-haiku-5-5",
        max_tokens=1024,
        messages=[{"role": "user",
                   "content": "One-word sentiment: The product quality is excellent!"}]
    )
)
```